The engineer behind a podcast show-notes generator wrote a startup script that compares her assistant's chosen processing region with what the workspace permits. She assumed that the platform only looks at this once, when the setting is saved.

Claude Managed Agents (beta) checks more often than that. Her assistant is an agent, a saved configuration that sessions are started from, and its region choice is the `inference_geo` pin in the `model` object. The API compares that pin with the workspace's `allowed_inference_geos` list at three points:

1. When the pin is set.
2. When a session is created from the agent.
3. On every turn of that session.

Her script isn't needed for enforcement, since the API repeats the comparison throughout a session's life. What her code should expect is a refusal at any of the three points, including partway through a session that began normally.